**Deleting a vault credential on Claude Platform on AWS**

*We use Claude Platform on AWS. I assume I delete a vault credential the usual way, by sending an Anthropic API key as a bearer token to api.anthropic.com?*

Anthropic's example for Claude Platform on AWS works differently. It calls a regional AWS host and signs the request with SigV4, using your AWS credentials:

```bash
curl https://aws-external-anthropic.$AWS_REGION.api.aws/v1/vaults/$VAULT_ID/credentials/$CREDENTIAL_ID \
    -X DELETE \
    -H 'anthropic-version: 2026-10-21' \
    -H 'anthropic-beta: managed-agents-2026-04-01' \
    --aws-sigv4 "aws:amz:$AWS_REGION:aws-external-anthropic" \
    --user "$AWS_ACCESS_KEY_ID:$AWS_SECRET_ACCESS_KEY" \
    -H "x-amz-security-token: $AWS_SESSION_TOKEN" \
    -H "anthropic-workspace-id: $ANTHROPIC_AWS_WORKSPACE_ID"
```

The access key ID and secret go in `--user`, the session token in `x-amz-security-token`, and the workspace in `anthropic-workspace-id`. Delete a Credential is a beta endpoint, and the example carries the `managed-agents-2026-04-01` beta header.